A greenhouse controller exposes "open vent" and "start pump" functions to an agent. The Rust developer has covered allowed calls and calls awaiting approval, and was about to write a rejection reply for blocked ones and a catch-all that runs anything else. Claude Managed Agents calls for neither.

These functions are custom tools, which run in your code and arrive as `AgentCustomToolUse` in the Rust SDK's beta stream. When `evaluated_permission` is `Deny`, do nothing, because the server answers the call itself. When the value is missing or unrecognized, leave the tool unexecuted. Returning `anthropic::Error::other(...)` exits your loop, and the session stays open.

```rust
// Last arms of: match &call.evaluated_permission
// Permission = BetaManagedAgentsAgentEvaluatedPermission
Some(Permission::Deny) => {} // the server answers it
other => {
    let problem = format!("Not running {}: its permission is {other:?}", call.id);
    return Err(anthropic::Error::other(problem));
}
```

The `other` arm catches `None` as well as any value that the earlier arms don't name.